**Q: My plan is to redeploy our previous release of self-hosted Claude Managed Agents first and tidy up agent configs afterward. A few agents got a session advisor on 0.20.0. Is that order fine?**

Reverse it. Go through your agents while 0.20.0 is still up and remove the session advisor from every one that has it, and only then redeploy the older release. The reason is that the old release can't start sessions for an agent with an advisor. Advisors are one of several features that you have to stop using before leaving 0.20.0. If you've also used the `multiagent_20261001` type, async tools or the Files API, each of those needs its own change while 0.20.0 runs.